**Reading the scope words in Managed Agents availability**

Most of what a developer needs to know about the availability of Claude Managed Agents turns on three small words: "every", "all" and "except". Each one sets how far a statement reaches. The statements below concern agent configurations, the reusable, versioned definitions of an agent's model, system prompt, tools, MCP servers and skills.

*Every* governs the beta status. Agent configurations are in beta on every model. The choice of model therefore has no bearing on the status, and an agent built on `claude-haiku-5-5` is as much a beta resource as one built on `claude-opus-5-6`.

*All* appears twice, once widening access and once widening a restriction. In the first use, model support is given as "All models" for each of four platforms: the Claude API, Amazon Bedrock, Claude Platform on AWS, and Claude Models on Google Cloud (Anthropic managed). The status beside each is Beta. In the second use, Managed Agents is "Not eligible" for HIPAA, and this applies to all Managed Agents sub-features. Agent configurations fall inside that scope, so limiting a project to them does not produce HIPAA eligibility.

*Except* attaches to zero data retention (ZDR) alone. Managed Agents is not eligible for ZDR, except for self-hosted Managed Agents under Legacy ZDR. The exception names two conditions, self-hosting and Legacy ZDR, and it describes deployments that meet both.

A common misreading carries that "except" across to HIPAA and concludes that self-hosting changes both statuses. Of the two data handling statuses, only the ZDR one has an exception, and the HIPAA ineligibility stands for Managed Agents as a whole.